# Support reply: one company, two workloads, one fallback question

**Customer question.** "We call `claude-sonnet-5-6` on Microsoft Foundry through a Claude SDK, and we also run an agent on Claude Managed Agents. Can client-side fallback retry refusals for both?"

**Reply.** It can serve the first workload but not the second.

Client-side fallback is SDK middleware that resends a refused request to the next model on a list that you supply. It is available only on the Messages API, which rules out Managed Agents. A refused turn in your agent has to be handled separately.

Your SDK workload qualifies on both model and platform. `claude-sonnet-5-6` is among the supported models, along with `claude-sonnet-5-5`, `claude-haiku-5-5`, `claude-opus-5`, `claude-opus-5-5`, `claude-opus-5-6`, `claude-fable-5`, `claude-fable-5-1`, `claude-fable-5-2`, `claude-mythos-5`, `claude-mythos-5-1` and `claude-mythos-5-2`.

Microsoft Foundry is a supported platform, with beta status. No platform offers the feature beyond beta: the Claude API, Claude Platform on AWS, Amazon Bedrock, Amazon Bedrock (bedrock-runtime), Claude Models on Google Cloud (Anthropic managed) and Claude Models on Google Cloud (Google managed) all carry the same beta label.

Before you install anything, find out whether server-side fallback is available to you. That option has the API perform the retry, so a refusal is resolved with one request, whereas the middleware needs two. Prefer it if you can use it. Client-side fallback is the right tool when you call Claude through the SDK and the API can't retry for your model or platform.